**Starting a task with the built-in browser**

The built-in browser in Claude Desktop opens for you once you describe what you want from the web. A request can be as plain as this one:

*Compare delivery times on these three suppliers' sites and put them in a table.*

Claude does the browsing, and the finished table appears in your conversation. The desktop app needs to stay open and online while Claude browses.